**Decision guide: `user.message` or `user.define_outcome` for a Managed Agents session?**

A Claude Managed Agents session starts working when you send it a kickoff event. Two event types can play that role, and you pick exactly one of them. Sending both is wrong. In the Python SDK each goes through `client.beta.sessions.events.send`.

Ask whether the job ends in one deliverable that can be checked, such as an artifact, a report or a pull request. If it does, the default is `user.define_outcome`. You supply a description and a rubric, which is a set of criteria. The harness grades every iteration against that rubric, and the agent keeps revising until its work passes.

```python
client.beta.sessions.events.send(
    session_id=session.id,
    events=[
        {
            "type": "user.define_outcome",
            "description": "Write a competitor-pricing report as report.md",
            "rubric": {"type": "text", "content": "- Every claim cites a source URL"},
            "max_iterations": 5,
        }
    ],
)
```

The rubric's `content` is a string. You may omit `max_iterations`, in which case it is 3. The highest accepted value is 20.

The other kickoff is an ordinary message, which carries a list of content blocks and no rubric:

```python
client.beta.sessions.events.send(
    session_id=session.id,
    events=[
        {
            "type": "user.message",
            "content": [{"type": "text", "text": "Review the auth module"}],
        }
    ],
)
```

| Question | `user.define_outcome` | `user.message` |
|---|---|---|
| Default for one checkable deliverable? | Yes | No |
| Fields shown above | `description`, `rubric`, optional `max_iterations` | `content` |
| Can it be combined with the other as kickoff? | No | No |